**What calls stop a Managed Agents deployment for a while and then start it again? I tried guessing a `/resume` path from habit.**

The word to use is `unpause`. Claude's beta Deployments API provides a pair of POST endpoints for this, one called Pause Deployment and one called Unpause Deployment:

```
POST /v1/deployments/{deployment_id}/pause
POST /v1/deployments/{deployment_id}/unpause
```

Each path takes the ID of the deployment in place of `{deployment_id}`. The first call pauses that deployment and the second unpauses it. For reference, a Managed Agents deployment's lifecycle status has two possible values, `"active"` and `"paused"`.